# Portal, API, or account team? EFS tasks on AWS and Google Cloud

On Claude Platform on AWS and Claude Models on Google Cloud (Anthropic managed), tasks related to Enterprise Frontier Safeguards (EFS) go through different channels. Use this guide to pick the channel for each one.

| What you want to do | Where to go | Timing |
| --- | --- | --- |
| Accept the EFS terms so you can offer EFS to customers | The Verification Portal | First setup step, done by an admin |
| Use EFS for your own team's work in an internal organization | Your Anthropic account team, not the portal | |
| Run your whole application under one user profile | Your Anthropic account team | Before you create any user profiles |
| Set up a bucket and key that a customer owns | Your Anthropic account team, which supplies the steps | Before the customer creates anything |
| Get the eligibility list | The API, or your account team | |

**Reaching the portal.** An admin clicks **Open Verification Portal** on the Console's Grants or Programs page (platform.claude.com/settings/grants), then follows the terms instructions written for their platform.

**The two time-sensitive rows.** The single-profile question and the customer bucket question both belong ahead of any creation work. For the first, you hold off on making profiles. For the second, your customer holds off on making the bucket, the key, or anything else.

**Choosing a route to the eligibility list.** The API download is made from a Claude Platform organization that meets two conditions: it's approved to offer EFS, and it has accepted the EFS terms. The alternative is to have your account team send you the file.